# Project tags in Claude Enterprise

Many organizations already sort their costs by codes: a work breakdown structure (WBS) code, a charge code, or a client-matter number. Project tags let a Claude Enterprise organization attach those same codes to projects, chats, and sessions, and then see most spend by tag in organization settings or through the API.

## The two pieces

A project tag consists of a tag and a value. The tag is the category that the organization reports on, such as `cost_code` or `client_matter`. The value is the code itself, such as `CC-1042`. Each tag holds one value per project, and a project can carry up to 16 tags. Every user in the organization can see tag names and values, so sensitive information belongs in neither.

## Which tags count

Work done in a project uses the project's tags. Work done outside a project can be tagged on the individual chat or session.

## Availability

Tags are available on Claude Enterprise plans. They are on automatically for eligible organizations, with no setting to turn on, so the first step is creating a tag. An organization is not eligible if it has any of these:

- A HIPAA configuration
- Customer-managed encryption keys (CMEK)
- Zero data retention (ZDR), including ZDR for Claude Code
- Minimal data retention
- FERPA
- Access Transparency
- Data stored outside the US

Organizations that route Claude Desktop through their own model provider can't use tags either.